An academic support director at a law school wants to know what a student actually sees after finishing a practice set, and whether it points anywhere useful.

The `bar-prep-questions` skill in the law-student plugin of Anthropic's claude-for-legal repository has Claude close each session with a report. It gives the score as X/N with a percentage, the missed questions with subtopic and what went wrong, the 2-3 weak subtopics where misses clustered, the strong subtopics, the pattern versus prior sessions on that subject, and a study plan update with the next scheduled session date.

The template's example for a persistent weakness sends the student to the plugin's Socratic drilling skill:

```
Hearsay exceptions missed in 3 of last 4 sessions — this is stuck. Route to /law-student:socratic-drill.
```

Its other example notes improvement from 40% to 70% on Evidence, with character evidence still shaky.